**Which Subtext tools handle session review? Names, please.**

The Subtext connector, which brings agent-oriented session replay to Claude through the Claude marketplace, lists six tools whose names begin with `review-`:

- `review-list-sessions`
- `review-open`
- `review-summary`
- `review-zoom`
- `review-snapshot`
- `review-close`

Subtext's listing says that agents call its session tools directly, and that these tools let an agent open a session, jump to a moment, and inspect and compare state in real production sessions. The connector's remaining tools are privacy tools, whose names start with `privacy-`.